Five classic OAuth scopes control access to Zoom call logs, according to the scopes reference bundled with the Zoom plugin's oauth skill in anthropics/knowledge-work-plugins. Two are for viewing call history (the user's own, or all users'), two for viewing and managing call logs (again the user's own, or all users'), and one for subaccounts. In that order their names are `phone_call_log:read`, `phone_call_log:read:admin`, `phone_call_log:write`, `phone_call_log:write:admin` and `phone_call_log:master`.